**Q: Why is one Claude Opus 5.6 response showing a server tool call and a client tool call together? I thought each response stuck to one kind.**

A single response can include both kinds, and Claude Opus 5.6 calls server and client tools in the same response more often than Claude Opus 5.5 does. It's a difference in frequency, so a loop that seemed fine on Claude Opus 5.5 may simply have met the mixed case less often.

This behavior can affect your application even when the API returns no error. If your requests use both server tools and client tools, check your tool loop (the code that reads tool calls and continues the conversation) and confirm that it handles a response containing both.